**Q: How do I get all the versions saved in a memory store when I'm using the Claude API on Amazon Bedrock?**

Call the List Memory Versions endpoint, which is part of the beta Claude API reference for Amazon Bedrock. It is a GET request on the memory store's `memory_versions` path:

```
GET /anthropic/v1/memory_stores/{memory_store_id}/memory_versions
```

Replace `{memory_store_id}` with the ID of the memory store whose versions you want to see. That is the only placeholder in the path, since listing works at the level of the whole store and needs no version ID. The Amazon Bedrock path begins with `/anthropic/v1/`, so keep that prefix when you build the URL.